Consider a Claude Managed Agents (beta) agent stored with `{"id": "claude-opus-5-6", "effort": "high"}` as its model. An update sending `{"id": "claude-opus-5-6"}` keeps the level at `high`. An update sending `{"id": "claude-opus-5-5"}` switches models, and the level becomes that model's default. Other omitted model fields are dropped in both cases, because `model` is replaced whole. Retention under an unchanged `id` is the exception made for `effort` alone.